The connect token of a Claude Enterprise MCP tunnel gives whoever holds it the ability to take requests, not the ability to read them. After an Owner revokes a leaked token, its holder may still have open connections for about 5 minutes, or up to 1 hour during an outage of Anthropic's token check. Requests taken over those connections can fail, but the holder can't read them with only the token. If stored keys or a host could also be exposed, check whether the compromise response applies.